Priya has hired a contract programmer for three months to clean up an old reporting script. He needs Anthropic's coding tool through the company's Claude Console organization, and Priya would rather not hand him control of the keys that run production.

The Claude Code User role in the Claude Console matches this job. It lets a person use the playground and Claude Code, access the Claude Code workspace in the organization, and view MCP tunnels. Managing API keys and webhook endpoints is listed under the Limited Developer and Developer roles, not under Claude Code User. The plain User role would be too narrow, because it can only use the playground. Priya asks an Admin to assign the contractor Claude Code User, since Admins manage users and their role assignments.